**How do I tell why Claude stopped generating?**

*I'm new to the Claude API. Sometimes a reply looks complete and sometimes it just ends. Is there something in the response that tells me what happened?*

Yes. A Claude API Messages response has a `stop_reason` field that reports why the model stopped generating. It takes one of these values: `end_turn`, `max_tokens`, `stop_sequence`, `tool_use`, `pause_turn`, `refusal` or `schema_enforcement_failed`. Read that field before you use the content. In the TypeScript SDK (`@anthropic-ai/sdk`) it sits directly on the response object:

```typescript
import Anthropic from "@anthropic-ai/sdk";

const client = new Anthropic();
const response = await client.messages.create({
  model: "claude-opus-5-6",
  max_tokens: 16000,
  messages: [{ role: "user", content: "What is the capital of France?" }],
});
console.log(response.stop_reason);
```